Updating the SDK is the remedy when an account does not support the installed version of the Zoom Meeting SDK for Windows, a condition returned as authentication code 10, `AUTHRET_CLIENT_INCOMPATIBLE`. The Zoom plugin's error table lists other actions for neighboring codes. Network issues lead to a firewall or proxy check and appear as 9, `AUTHRET_NETWORKISSUE`. A busy service is retried later and appears as 6, `AUTHRET_SERVICE_BUSY`. An unknown error sends the developer to the logs under 5, `AUTHRET_UNKNOWN`. The initial status is 7, `AUTHRET_NONE`.